"SKILL.md encodes the right behavior; CLAUDE.md guardrails are the net" is the core design principle of the Claude for Legal contributing guide. `SKILL.md` holds one skill's steps, and `CLAUDE.md` holds a plugin's shared guardrails. The guide calls it a "design smell" when a skill's correct output depends on a guardrail catching a mistake that the `SKILL.md` would have made. Its reasoning is that such a rescue relies on the guardrail firing consistently, and the rescue doesn't happen on a bad run, a weaker model, a terser prompt, or with a future editor who reads only the skill text.